**The `"Write|Edit"` prompt hook in plugin-dev**

For file write validation, the plugin-dev hook migration guide for Claude Code plugins offers a prompt hook, evaluated by an LLM, with matcher `"Write|Edit"`. Its prompt inserts the path and a content preview:

```json
{
  "matcher": "Write|Edit",
  "hooks": [
    {
      "type": "prompt",
      "prompt": "File path: $TOOL_INPUT.file_path. Content preview: $TOOL_INPUT.content (first 200 chars). Verify: 1) Not system directories (/etc, /sys, /usr) 2) Not credentials (.env, tokens, secrets) 3) No path traversal 4) Content doesn't expose secrets. Return 'approve' or 'deny'."
    }
  ]
}
```

According to the guide, this version considers content as well as the path, handles symlinks and edge cases, and can detect secrets in content.